An outside statistician is handed a draft protocol and asked whether he could run the mid-trial analysis from the text alone. The draft says only that enrollment may stop if results look poor, so he cannot. Section 9.4.6 of the FDA clinical protocol template, in the anthropics/healthcare clinical-trial-protocol skill from Anthropic, sets the standard the draft misses.

If statistical rules will be used to halt enrollment into all or a portion of the study, for example for safety or futility, the protocol should describe the statistical techniques and their operating characteristics. If formal interim analyses will be performed, it should "provide unambiguous and complete instructions so that an independent statistician could perform the analyses." He asks the authors to add the stopping techniques, their operating characteristics and full instructions.